**I've used Claude Tag in our Slack workspace for a while, and my understanding is that it looks at each message separately when choosing whether to reply. Is that still how it works?**

That describes the earlier behavior, which Anthropic changed in a beta update announced on August 13, 2026. Before that update, Claude Tag judged each Slack message on its own. Since the update, it draws on three things when deciding whether to respond: context from across the entire channel, its memory, and your standing instructions. The changelog lists the update for Team and Enterprise accounts in Slack.